**Branch protection rule for a smoke eval**

A branch protection rule turns a smoke eval into a required check, meaning one that must pass before a pull request can merge. The smoke eval is the small set of cases that tests a Claude prompt in CI on every pull request. The rule is part of the branch, not of the workflow file, so it has to be turned on separately from adding the workflow. Until it is on, a red X from a failed eval is just a warning.